**My C# code misses the first events of a Claude Managed Agents session. Why?**

*I call `StreamStreaming`, send my message, then start looping. Some early events never show up.*

Two behaviors combine here. A session's server-sent event (SSE) stream delivers only events that happen after it is open, and in the C# SDK the plain `StreamStreaming` call doesn't connect until you begin reading it. Your message goes out while no connection exists. Open the stream through `WithRawResponse` first, and send afterwards:

```csharp
using Anthropic.Models.Beta.Sessions.Events;

var events = client.Beta.Sessions.Events;
using var stream = await events.WithRawResponse.StreamStreaming(session.ID);
await events.Send(session.ID, new()
{
    Events =
    [
        new BetaManagedAgentsUserMessageEventParams
        {
            Content = [new BetaManagedAgentsTextBlock { Text = "Write a script that prints the first 20 primes" }],
        },
    ],
});
```

These Managed Agents methods are beta and live under `client.Beta`, where they add their beta header themselves.